A film studio's render-queue agent runs shell commands on a cloud virtual machine. The developer stripped credential files out of the container, blocked outbound internet traffic, and considered the job finished. A colleague then points out that the provider's internal metadata address still answers from inside the container.

That path needs closing. When Claude Managed Agents (beta) is used through a cloud platform with a self-hosted sandbox, the worker that claims work and runs tools authenticates with that platform's credentials. Tool calls should execute in a place from which neither those credentials nor the cloud metadata server can be reached.

The rule is the same on every cloud platform, including Claude Platform on AWS and Claude Models on Google Cloud (Anthropic managed). The studio's VPC and firewall rules determine the sandbox's network access, so the developer limits outbound traffic to the endpoints the tools require.